# Full handoff report and weekly digest compared

The file `references/template.md`, in the `oncall-handoff` skill of Anthropic's claude-tag-oncall plugin (repository anthropics/claude-tag-plugins), defines a full handoff report and a compact variant called the weekly digest.

| | Full report | Weekly digest |
|---|---|---|
| Reader | The incoming oncall | A broad audience |
| Length | Two phone screens; overflow means something is not carrying its weight | One screen |
| Grouping | Five sections, fewer on a quiet window: TL;DR, Open items, Incidents, Alerts and pages, Notes for next oncall | By service, not by category |
| Ending | Notes for next oncall | Carried-forward and resolved counts, with a link to the full report |

The two differ most in how much they say about paging. In the full report, Alerts and pages opens with the counts of pages, high-urgency pages and distinct monitors, compared with the previous window. It separates business hours from off-hours (nights and weekends, judged by the team's workday in channel-local time) and reports intake: how many alerts drew any human response, whether an ack, a reply or an action. The digest's header keeps only totals for pages, high-urgency pages, incidents and open items:

```
**Oncall week <start>–<end> <tz>** — <N> pages (<H> high), <I> incidents, <O> items open.
```

One line per service follows, and then the closing line:

```
Carried forward: <n> items, <r> resolved this week. Full report: <link>.
```

The template is used by copying its headings, following the guidance under each, and deleting that guidance along with any section that would be empty. It also yields to local practice. A different template set by the team's playbook, runbook, imported custom-instructions doc, oncall memory, or a person in the channel takes precedence.